A school-bus routing tool talks to Claude Managed Agents through a thin HTTP wrapper. Its author has stubbed six functions (chat, stop, approve, return data, start a graded task, add context) and is hunting for six URLs.

There is only one. An application sends its events to a session through `POST /v1/sessions/{id}/events`, and the event type says what is meant:

| Stub | Event type |
| --- | --- |
| Chat | `user.message` |
| Stop a running agent | `user.interrupt` |
| Approve or deny a paused tool call | `user.tool_confirmation` |
| Return a custom tool's result | `user.custom_tool_result` |
| Start a rubric-graded iterate loop | `user.define_outcome` |
| Append system-level context | `system.message` |

All six stubs can share a single send function. The last row carries a condition: `system.message` depends on the agent's primary model, and it is rejected on an unsupported one such as Claude Sonnet 5.